**What is Code with Claude? Is it a course or something?**

Code with Claude is Anthropic's developer conference, so it is an event that you attend or watch, and it runs for a full day. Anthropic built it for developers and founders. The day consists of live workshops, demos of the latest capabilities, and 1:1 office hours, meaning individual conversations with the teams behind Claude. In its March 18, 2026 announcement of the 2026 edition, Anthropic summarized the event as "Technical sessions, live demos of new capabilities, and office hours with Anthropic engineers," and said that people could either watch live or apply to attend in person.